A marketer who needs to see how competitors position themselves and what messaging they use can have Anthropic's Marketing plugin research them and produce a comparison by running `/competitive-brief`. When the question is instead how marketing has performed, with key metrics, trends and recommendations for optimization gathered into one report, the command to run in the same plugin is `/performance-report`.